`AllowedHosts`, with a capital A, is how the C# and Go SDKs write the host list used with `limited` networking in a Claude Managed Agents (beta) environment. Java and PHP start the name in lowercase, as `allowedHosts`. The general form is `allowed_hosts`. All three spellings refer to one list, which also applies to web search and web fetch, and those tools return nothing when it has no hosts.